A file can be out of reach because it isn't there or because access is blocked. If permissions prevent creating, reading or modifying it, an appropriate message is "Error: Permission denied. Cannot write to file." If Claude attempted to view or change something nonexistent, "Error: File not found" is the example wording.

```json
{
  "type": "tool_result",
  "tool_use_id": "toolu_01A09q90qw90lq917835lq9",
  "content": "Error: Permission denied. Cannot write to file.",
  "is_error": true
}
```

Both messages are returned to Claude in a `tool_result` block flagged `"is_error": true`, the error format for the Claude API's text editor tool, `str_replace_based_edit_tool`.